**Troubleshooting: a newly added rule gives an unexpected verdict**

Applies to the Python pipeline in the Claude Cookbook guide "Content policy enforcement with Claude", after a rule has been added with `compile_single_rule`. The running example is the guide's synthetic rule that flags sign-up bonuses over $1000 and blocks them in New Jersey.

**Check 1: the fields predate the rule.** The rule depends on `signup_bonus_over_1000`, a derived field (a judgment that the model makes during extraction). An extraction made before the field existed does not contain it. Re-extract with the derived fields of the new ruleset version, `active_v2`, and only then evaluate:

```python
fields_v2 = extract_fields(submission, schema, active_v2["derived_fields"], image_path=img_path)
print(evaluate(active_v2["rules"], fields_v2, context).explain())
```

**Check 2: the rule is listed as out of scope.** The policy sentence produced a pair of rules that share the test `signup_bonus_over_1000 eq true` and split the map between them. The `block` rule covers `state eq "NJ"`, and the `flag` rule covers `not state eq "NJ"`. For a New Jersey placement, seeing `custom_signup_bonus_over_1000_review` under "out of scope" is correct.

**Check 3: the judgment came back null.** The field's `judge` instruction asks for null when a bonus is offered without a determinable value, for instance "huge welcome bonus" or a match percentage with no cap. It also directs the model to take the maximum of an "up to" offer and to convert other currencies roughly into USD, so compare the ad with those cases before calling the value wrong.

**Check 4: an unrelated rule started firing.** Extraction is the one stage of the pipeline that is nondeterministic. In the guide's run the same creative had `text_coverage` `"low"` at first and `"medium"` after re-extraction, which fired `3.1b_text_coverage_medium`. Production tuning for such variation belongs in field descriptions, judge instructions and image quality.